**Q: How does launch-review keep work on separate matters apart? I'm in-house and have never been asked to pick one.**

That fits the default. In the product-legal launch-review skill from Anthropic's claude-for-legal repository, matter workspaces are disabled by default for in-house users, so practice-level context is used and the matter machinery stays invisible. The setting is `Enabled` under `## Matter workspaces` in the practice-level CLAUDE.md. If workspaces are enabled and no matter is active, the skill has Claude ask which matter the work is for, and you run `/product-legal:matter-workspace switch <slug>` or say `practice-level`. It then loads the active matter's `matter.md` for context and overrides, and writes outputs to this folder:

```
~/.claude/plugins/config/claude-for-legal/product-legal/matters/<matter-slug>/
```

Another matter's files are never to be read unless `Cross-matter context` is `on`.